# Design note for administrators: defaults for MCP skills in Claude Code

MCP skills are skills that MCP servers, including claude.ai connectors, deliver to Claude Code. Whether members of an organization can use them depends on the plan, the hosting route, and organization settings.

**Plan defaults.** Team and Enterprise members who sign in with `/login` start with MCP skills off, and the organization has to turn them on. People on Pro, Max, and Ultra plans who use `/login` already have them. On January 21, 2027, the Team and Enterprise default switches to on. It stays off for organizations with a compliance setting such as HIPAA, zero data retention, or customer-managed encryption keys.

**Compliance settings.** An organization with HIPAA enabled has no support for MCP skills. With zero data retention, cloud sessions are unsupported. In some other organizations, including those with customer-managed encryption keys, connector skills don't work in Desktop app or cloud sessions.

**Cloud providers.** On Amazon Bedrock or another cloud provider, MCP skills remain off until the administrator enables them. The compliance restrictions above give way there to the administrator's decision.

**Custom connectors.** Anthropic scans skills from custom connectors only while an Enterprise organization leaves security scanning on. The setting sits in the **Policy** tab or page of **Organization settings** and is named **Plugin security scanning** or **Skill and plugin security scanning**. While it is on, each skill version waits for its scan before loading and is blocked on failure. Some organizations, including those with zero data retention or customer-managed encryption keys, are an exception: their connector skills load unscanned after an Owner turns on **Skills over MCP**.